**How do I open a password-protected PDF in Python, the way Anthropic's PDF skill does it?**

Use pypdf. In `skills/pdf/REFERENCE.md` from the anthropics/skills repository, the file is opened with `PdfReader`, the `is_encrypted` property is checked, and `decrypt` is called with the password only when that property is true:

```python
from pypdf import PdfReader

try:
    reader = PdfReader("encrypted.pdf")
    if reader.is_encrypted:
        reader.decrypt("password")
except Exception as e:
    print(f"Failed to decrypt: {e}")
```

Both opening the file and decrypting it sit inside the try block, so an exception from either step prints "Failed to decrypt" followed by the error. Replace `"encrypted.pdf"` and `"password"` with your own file name and the document's password.